**`user.custom_tool_result` follows the confirmation on an `ask` call**

`user.custom_tool_result` returns the output of a custom tool, which your own system runs, to a Claude Managed Agents (beta) session. When the call's `evaluated_permission` is `ask`, it is the second of two events. The first is `user.tool_confirmation`, the same event that other tools take. Here `call_tool` is your Python function:

```python
client.beta.sessions.events.send(
    session.id,
    events=[
        {
            "type": "user.tool_confirmation",
            "tool_use_id": event.id,
            "result": "allow",
        },
    ],
)
client.beta.sessions.events.send(
    session.id,
    events=[
        {
            "type": "user.custom_tool_result",
            "custom_tool_use_id": event.id,
            "content": [
                {"type": "text", "text": call_tool(event.name, event.input)}
            ],
        },
    ],
)
```